Reloading the page ends the browser tab's hold on a conversation with Claude in the Claude for Government admin portal, and so does clicking **Start over**. Up to that point, the tab is what retains the exchange. This applies to Ask Claude, the panel where administrators put questions about Claude for Government and their own deployment.